While wiring a language-tutoring app on Azure Container Apps to the Claude API, a developer knows that managed identity tokens can last 24 hours and that Anthropic must be told to accept that. He searches the Claude Console's **Connect workload** wizard for the setting and finds no box for it.

The box does not exist during creation. The wizard configures Workload Identity Federation, and its **Microsoft Entra** tile creates the federation issuer (the record for the Entra tenant) with `max_jwt_lifetime_seconds` set to `7500`. Managed identity workloads need `86400`.

The change comes afterward. He completes the wizard, opens the **Issuers** tab on the Workload identity page at `platform.claude.com/keys/workload-identity`, edits the issuer, and raises `max_jwt_lifetime_seconds` from `7500` to `86400`. Updating the issuer through the Admin API is the alternative.